A pipeline that publishes zipped plugins to a Claude Enterprise organization has one pitfall to plan for: after a failed upload, the Anthropic Python SDK can resend it without being asked. The upload itself is short. The open archive and optional release notes go to the Plugins API method `client.organization.plugins.create`, whose result exposes the new plugin's ID and the ID of the version served to members.

```python
client = anthropic.Anthropic()

with open("dist/sales-toolkit.zip", "rb") as archive:
    plugin = client.organization.plugins.create(files=[archive], release_notes="First release")

print(plugin.id, plugin.served_version_id)
```